**When no Opus model qualifies as advisor**

Every Opus advisor, `claude-opus-5-6` included, is an invalid choice for certain executors in the Claude API's advisor tool (beta), where the executor is the top-level `model` and the advisor is named in the tool definition. For one pair of executors, four advisors remain: `claude-fable-5-1`, `claude-mythos-5-1`, `claude-fable-5-2` and `claude-mythos-5-2`. A consultation cannot be compelled either, because a forced `tool_choice` is rejected and only the prompt can encourage the call. That pair is `claude-fable-5-1` and `claude-mythos-5-1`.